**Decision guide: picking a Claude feature for your request**

Work through these questions in order to choose among Claude's web search, extended thinking, and research.

**1. Does the answer depend on information from the web or from your integrations?**
If it does not, and you simply want Claude to think harder about the question, use extended thinking by itself. That is the best option when you want neither web searches nor integrations involved. Requests in this group include working a mathematical problem, tracking down a bug in code, and examining a philosophical concept. "Optimize this algorithm for better performance" is a typical prompt, as is "analyze the bioethics of organ donation from multiple perspectives."

**2. Is it a quick fact that you need?**
Choose web search. Today's weather, information on one particular company, the latest news headlines, and a current detail such as "who won the Lakers game last night?" all belong here.

**3. Do you want to direct the searching yourself?**
Web search helps in this case too. You describe in general terms what Claude should look for, and Claude takes on the work of running the searches and analyzing what comes back.

**4. Do you need an in-depth report drawn from many sources?**
Use research. It builds detailed reports by synthesizing material from multiple sources, both on the web and in your integrations.

| Your need | Feature |
|---|---|
| Harder thinking, no web or integrations | Extended thinking alone |
| A current fact such as weather, headlines, or a score | Web search |
| More control over what gets searched | Web search |
| An in-depth, multi-source report | Research |